**I'm reading a Claude feature page that marks the feature as eligible for "ZDR". Can I record it as covered by Enterprise Frontier Safeguards?**

Not on that basis. While Enterprise Frontier Safeguards (EFS ZDR), which is in beta, rolls out, the plain term "ZDR" in Anthropic's documentation refers to legacy zero data retention (Legacy ZDR) everywhere outside the Enterprise Frontier Safeguards guide. A feature page is outside that guide, so its statement tells you about Legacy ZDR only. The two are separate data handling arrangements for the Claude API. To learn whether EFS ZDR covers the feature, look it up in Anthropic's feature eligibility table, which lists the API features that each arrangement covers.